**New admin here. Can I choose which model people get when they leave Claude Code on Default?**

On a Claude Enterprise plan, yes. Organization admins set an organization default model in the claude.ai admin console, either for everyone in the organization or separately for each custom role. Once it is set, the Default option in Claude Code resolves to the model you chose. Members need Claude Code v2.1.196 or later. Keep two limits in mind: the setting is a starting point that members can move away from, not a restriction, and it reaches only sessions authenticated with the Anthropic API. For other deployments, set the `model` key in managed settings.